**A colleague says that when a custom tool call hangs on `requires_action`, it always means somebody forgot to approve it. Is that the whole story?**

That covers one of two cases. On a self-hosted sandbox in Claude Managed Agents, which is in beta, a custom tool call that never returns leaves the session `idle` with a `requires_action` stop reason for either of these reasons:

1. The call needs your tool confirmation, which is the approval your colleague has in mind.
2. No worker or client serves that tool, so nothing is in place to return a result.

Because both causes produce the same state and stop reason, check each one. If no confirmation is outstanding, look at whether any worker or client actually serves the tool that the agent called.